A museum's audio-guide app answers visitors' questions about its exhibits, and the developer wants Claude to reuse the long exhibit catalogue instead of processing it anew each time. She has looked for a way to say "everything up to here is reusable."

In the Claude API, this is prompt caching, and the point she wants to set is called a breakpoint. A breakpoint is a field added to a content block: `"cache_control": {"type": "ephemeral"}`. The block can be a text block in `system` or a content block inside a message. In request JSON:

```json
{"type": "text", "text": "<exhibit catalogue>", "cache_control": {"type": "ephemeral"}}
```

The cache key comes from the exact bytes of the rendered prompt up to that block, including whatever precedes the catalogue. All of that earlier content has to stay identical between requests, or the cached entry won't match.